"Claude can't read this bank." is a message in Personal Finance, Claude's US-only beta on Pro, Max and Ultra plans, and the fix is to relink before unlinking. Use "Link another account" to link the same bank again. If Claude asks, choose "Switch to the new link," or "Keep both" when that option isn't offered. Should the old entry still be listed afterward, unlink it at that point. There is one exception: with 16 banks already linked, which is the limit, unlink this bank first and then link it again.